**So skills bring material into Claude's context and context editing takes material out. Do I have that right?**

You do. In its April 2026 article on agent harness design, Anthropic describes context editing as the inverse of skills. Skills give Claude the freedom to assemble its own context window: a short description of each skill is pre-loaded, and Claude can read the full skill when a task calls for it. Context editing works in the other direction, providing a way to selectively remove context that has become stale or irrelevant. The article gives two examples of such content: old tool results and thinking blocks.